A regional sales trainer, Lucía, spends her mornings at a desk and her afternoons driving between stores. She wants to begin a piece of work before leaving, see how it is going during a stop, and collect the result wherever she ends up. Claude Cowork, the Claude product that carries out a task a user hands over, supports this pattern through the mobile and web versions Anthropic announced on July 7, 2026, in a beta starting with Max users. Sessions and files go with the user on any device, so the work follows the person. Lucía starts the task at her desk, checks on it from her phone by opening Cowork from the sidebar of the Claude app for iOS and Android, and picks up the finished output anywhere.